The Anthropic Trust Center is where Anthropic provides its security and compliance overview. It holds certifications, namely SOC 2 Type II and CSA STAR, together with pen test (penetration test) reports and compliance documentation. Administrators setting up Claude Enterprise are directed to review security details at the Trust Center during technical setup, before launching Claude to their organization.